**Q: Our Slack admin keeps mentioning "Bundles" for Claude Tag. What does a Bundle actually do, and how do plugins fit in?**

A Claude Tag Bundle is what gives Claude its tools in Slack. You attach a Bundle to Slack channels and workspaces, and Claude gets the Bundle's tools in those places. A Bundle can also load plugins into Claude's sessions. Each plugin adds components such as skills, hooks, and MCP servers, which is how a team's workflows become available to Claude in Slack. You can manage which plugins a Bundle loads from your own systems through the Claude Tag API, which is in beta and open to Claude Enterprise organizations only.